The **Connect tokens** section on a Claude Enterprise MCP tunnel's page holds the **Create connect token** button. An Owner clicks it, enters a name, selects a lifetime under **Expires in**, copies the token while it is shown that one time, and records when it expires so the date can be tracked. Any tunnel client that connects with the token can receive any request for the tunnel. For another install of an existing tunnel, the Owner opens that tunnel's page rather than creating a tunnel, and names the new token for that install.